A support engineer at an event ticketing company inherits a half-finished page meant to show Zoom meetings in the browser. It fails for some meetings, particularly those hosted by outside organizers, and he needs a list of likely causes.

The "Custom Meeting UI (Web)" guide in the partner-built Zoom plugin (anthropics/knowledge-work-plugins) names common failure points. One is writing `passWord` where Component View expects `password`. The others are:

- Wrong route: using the Video SDK instead of Meeting SDK Component View, the option for rendering real Zoom meetings in a page.
- Missing backend signature generation.
- Missing OBF/ZAK requirements for meetings outside the app account.
- Missing SharedArrayBuffer headers when higher-end web meeting features are expected.

Given the outside organizers, the OBF/ZAK item is the one to check first. The guide's references include `meeting-sdk/web/troubleshooting/error-codes.md`.